**Adopting async tools. Any tool names in my existing set that could clash?**

Look for one called `wait`. Async tools on the Claude API, which need a model that supports them, rely on the wait tool, and that tool is declared under this name:

```json
{ "type": "wait_20261101", "name": "wait", "max_wait_seconds": 600 }
```

The `tools` array can't hold both this entry and a custom tool named `wait`. Keeping only yours doesn't solve it, because a custom `wait` isn't counted as the wait tool, and requests containing running or late results must have the real entry. Rename your tool to something else, for instance `pause_for_input`, and declare the wait tool alongside it.